Surprises, early approaches that failed, and the decisions that got the most value out of Claude Opus 4.6 are the lessons that Shortcut and Hex share from building on the model. Questions go to three practitioners in a Q&A: Nico Christie of Shortcut, Olivia Koshy of Hex and Carly Ryan of Anthropic. Both the lessons and the Q&A are part of "Building Products on Claude Opus 4.6 — A Customer Success Story with Shortcut and Hex," an on-demand webinar.